`interest_rate_curve` is the government yield curve tool on the LFA MCP Server, which supplies analytics from LSEG (London Stock Exchange Group) to the LSEG Financial Analytics Plugin. It works in two phases: the available curves are listed first, and curve points are calculated second. The tool returns par and zero rates, discount factors and forward rates.